An HR software vendor generates long onboarding handbooks. After the second pause in one answer, its code had stacked two separate assistant entries in the history, and it pushed an empty entry whenever nothing had finished yet.

Both habits are wrong for Resumable Messages, the Claude API beta (header `resumption-2026-10-08`) in which one assistant turn spans several requests. All complete blocks of the turn go into a single `assistant` message at the end of `messages`. After the first pause, the code creates that message from the response's `content`. After the second pause, it adds the new blocks to the same message. Each resuming request uses the newest resumption token, the one from the response just received, in `resumption.token`. If no block of the paused turn is complete yet, the code leaves `messages` exactly as it is and sends only the token with the same request.